The `auto` permission policy in Claude Managed Agents triggers a fresh server evaluation for every tool call. That evaluation weighs three things: which tool is being called, the input of this particular call, and the content of the session up to that point. The server then runs the call, denies it, or pauses it for the client's approval. Because input and session content both count, two calls to the same tool can end differently.

```json
{ "permission_policy": { "type": "auto" } }
```